After finishing a web-research agent, a developer starts a desktop photo-cataloging agent and wants to reuse the same setup arguments, including the address check and upload folders. Only some carry over. In the beta toolsets of Anthropic's Python and TypeScript SDKs, the browser class accepts more constructor options than the computer class.

| Python | TypeScript | Browser | Computer |
| --- | --- | --- | --- |
| `configs` | `configs` | Yes | Yes |
| `confirm` | `confirm` | Yes | Yes |
| `tool_configs` | `toolConfigs` | Yes | Yes |
| `url_policy` | `urlPolicy` | Yes | No |
| `file_policy` | `filePolicy` | Yes | No |
| `_browser_state` method | `browserState` | Yes | No |

The last row supplies the browser's state report, which Python takes as a method. Each option means the same thing in both languages. For the desktop agent, the developer keeps `configs`, `confirm` and `tool_configs` and drops the URL policy, file policy and state report.